**Matching the judge to the eval's needs**

An eval that must run on every pull request needs a cheap, fast grader, and `claude-haiku-5-5` meets that need. Quality criteria subtle enough to slip past a weaker judge justify paying for `claude-opus-5-6`. Between those cases, `claude-sonnet-5-6` offers a balance. These tradeoffs hold whether the judge scores one output against a rubric (pointwise) or chooses between two outputs (pairwise). Whatever the pick, it should differ from the exact model that the eval is testing.